**What's the last step before unpausing if I don't want the cleanup to eat old session files? I'm an administrator on our self-hosted Claude Managed Agents server, and the agent currently reports `pausing`.**

Reset each session's idle time, but not yet. Wait until the agent's status reads `paused`, and then send the requests just before you unpause. The reset itself is an update session request with no changes in it. Send one, as an administrator, to every session that is idle or `paused`. The step matters because a session that has gone past its idle limit can lose its `/workspace` volume, where its files live, soon after the agent is unpaused.